# Briefing: Ramp and Expensify at month end

**Purpose.** In Anthropic's Small Business plugin, the month-end-prep skill draws on Ramp and Expensify for card spend and expense detail. These two systems close the gap between what a business actually spent and what has been coded.

**What gets pulled.** The skill directs Claude to pull outstanding transactions and unsubmitted expenses. Anything uncoded is flagged as an open item in the close packet, the document that goes on to accountants and lenders, so it does not disappear. The skill's sample looks like this:

```
Open items:
  USD 4,180 in Ramp card spend, 23 transactions, not yet coded
  USD 610 in Expensify reports submitted but not approved
```

The stated reason is that an owner who closes the month without seeing such items closes on a number that is wrong.

**Expensify.** This connection is read-only search. It reports expenses, reports, receipts and approval states, and it changes nothing. Its has-receipt filter surfaces the substantiation gap, meaning expenses that have no receipt attached. The skill offers "USD 2,140 across 17 expenses with no receipt attached" as a close-packet line that an accountant will actually use.

**Ramp.** Unlike Expensify, Ramp is able to write, but the close is not where it does so. During the close it is read only for card spend, bill status and account balances. Approving a bill or marking it ready to sync belongs to a separate skill, `ap-processor`, behind that skill's own payment gate.

**Overlap.** Ramp reimbursements overlap Expensify, and the skill requires counting them once.